**`async_tools` in self-hosted Claude Managed Agents**

`async_tools` is the session-creation field for async tools. The Java and PHP SDKs call it `asyncTools`, and the C# and Go SDKs call it `AsyncTools`. In self-hosted Claude Managed Agents, async tools work with four inference providers: `anthropic`, `bedrock`, `vertex` and `foundry`. Omit the field when you create a session if the server uses `gateway` (your own model gateway) or if you are in AWS GovCloud.